**One check, two deployments: verifying a Claude Enterprise MCP tunnel's certificate on Helm and Docker Compose**

When setup adds a certificate authority (CA) to a Claude Enterprise MCP tunnel that used to work, both deployment types begin the switch with the same question: did the stored CA sign the stored server certificate? In both, `OK` from `openssl verify` (OpenSSL 3) permits you to continue, and without it you revoke nothing. The mechanics differ.

**Docker Compose** keeps both files in `data/`, so one command in the first host's deployment directory is the whole check:

```bash
sudo openssl verify -no-CApath -no-CAstore -CAfile data/ca.crt data/tls.crt
```

Nothing is chained to this command, so you read the result and decide.

**Helm** keeps both in the `mcp-tunnel` Secret. The CA is written to a local `ca.crt`, replacing any file of that name in the current directory, and the restart is tied to the check:

```bash
kubectl -n mcp-tunnel get secret mcp-tunnel -o jsonpath='{.data.ca\.crt}' | base64 -d > ca.crt
kubectl -n mcp-tunnel get secret mcp-tunnel -o jsonpath='{.data.tls\.crt}' | base64 -d |
  openssl verify -no-CApath -no-CAstore -CAfile ca.crt &&
  kubectl -n mcp-tunnel rollout restart deployment/mcp-tunnel &&
  kubectl -n mcp-tunnel rollout status deployment/mcp-tunnel
```

A failed verification ends the chain before the rollout. Argo CD and `kubectl apply` (including Kustomize) follow the Helm instructions wherever they have none of their own, and an install with another name uses it in place of `mcp-tunnel`.

The final cleanup also differs slightly. On either deployment, an Owner (Owner or Primary Owner) revokes under **Setup tokens** each setup token that you got for the install and that isn't yet revoked. Helm adds one task: deleting any `tunnel-setup` Secret. Docker Compose has no such Secret, since setup prompts for the token there.

Research preview tunnels need release 3.0.0 or later for these steps.